A scheduling assistant on the Claude API needs Claude to know the current time on each call. Writing the time into the system prompt alters its bytes from turn to turn, and prompt caching depends on an identical prefix. The time belongs in the newest `user` message, while `system` remains a byte-stable constant. Request IDs and similar per-request values go in the same place. When such a value ends up in `system`, cache diagnostics typically reports the `cache_miss_reason` type `system_changed`.